The head of operations at a mid-sized firm is deciding which teams should hear about a market-intelligence add-on for Claude. He has engineers, accountants, a small strategy group, two marketers and a handful of consultants who bill clients for market studies, and he doesn't want to brief people who have no use for it.

The marketplace listing for the Euromonitor Passport connector names its intended audience: insights, strategy, research, marketing, and consulting professionals. On his roster, that points to the strategy group, the marketers and the consultants. The fit follows from what the connector does, which is answer market questions in natural language from Passport's proprietary data and expert analysis. Whichever teams he briefs, their questions must fall within the industries and geographies that the firm's Euromonitor Passport subscription covers.